**`error.details.error_code` on Update Workspace Member**

`error.details.error_code` is the location in the response body where Update Workspace Member, a beta organization endpoint of the Claude API, reports its specific error codes. Two codes belong to this endpoint: `workspace_member_limit_exceeded` (HTTP status 400) and `sandbox_egress_restricted` (HTTP status 403). The endpoint is not limited to those two failures, since it can also return the general HTTP errors that any method can return.